**When a `Bash(*)` allow rule doesn't stop the prompt**

You can have a `Bash` or `Bash(*)` allow rule in Claude Code, sandbox auto-allow mode turned on, or a `PreToolUse` hook that returns `"allow"`, and a certain kind of command will still prompt or be denied. It is one where the shell's interpretation might not match Claude Code's, so a deletion could go unchecked. Claude Code gives it the handling of a critical-path removal, as if it targeted a protected directory like your home directory. At a prompt, look the command over before approving; after a denial, your own shell can run it. The prompt's reason starts with `Dangerous rm operation not ruled out`.